**Mentor's notes from a demo day: five startups building on Claude Platform**

After each pitch, I noted whether the product is a promptable or non-promptable offering. On Claude Platform, that classification rests on what end customers, the startup's own users, can do with the product.

**Team 1, API reseller.** Customers submit their own prompts, and the team passes Claude's responses through. This is a model gateway or resold API access, which is promptable.

**Team 2, agent studio.** Users write instructions for agents of their own, and they receive whatever those agents produce. Agent and app builders of this kind are promptable.

**Team 3, video tool.** The founder argued that a product returning video rather than text must be non-promptable. Users can describe any scene and get a video of it, which matches the typical promptable video generator. Promptable offerings differ in what they return: a coding assistant gives code and explanations for any feature, fix, or script described.

**Team 4, writing app.** Users request a document and then direct edits to any part of it, steering the text to any subject. That is an open-ended drafting tool, also promptable.

**Team 5, furniture shopping assistant.** Today it returns catalog listings, which is the non-promptable version. The demo's final slide showed Claude's unrestricted replies appearing next to those listings, and that version would be promptable.

Team 5 asked which class shopping assistants belong to. The category has no single answer, and neither do support assistants, domain or company-data assistants, meeting recaps, or document and podcast summarizers. Claude Platform's examples are typical versions, and small product decisions can change the result for a specific product.